**Q: I administer Claude Desktop on third-party (3P) and want users asked about every single site before Claude acts in the built-in browser. Which settings do that, and is there a downside?**

Two keys do it together: set `autoModeEnabled` to `false` and `disableBypassPermissionsMode` to `true`. Auto mode and bypass permissions mode are the two permission modes in which Claude uses most sites without a question (from version 19.28495.1), so both have to go.

The cost is that with `autoModeEnabled` at `false`, the safety classifier no longer reviews Claude's actions on a site. You keep the per-site question and lose that review. If you only want to limit the sites that Claude opens without a question, restrict which sites Claude can open instead.